**Q: I thought pointing Claude Code at our LLM gateway sent everything through it. Why does our egress monitoring show blocked connections to Anthropic and GitHub?**

The gateway, your organization's proxy to the model provider, carries model requests. Claude Code also makes nonessential background requests that bypass it, including version checks, telemetry, release notes, and similar calls. These go to Anthropic and to third-party services such as GitHub.

When a network permits egress only to the gateway, those requests fail, and they can surface in monitoring as blocked connections. Setting `CLAUDE_CODE_DISABLE_NONESSENTIAL_TRAFFIC=1` turns this traffic off. It also disables auto-updates, and it leaves on the WebFetch domain safety check and the first-session addition of the official plugin marketplace.